**We don't buy from Anthropic at all. We use Claude Fable 5.1 through another company's software. Could zero data retention ever reach us that way?**

Possibly, depending on the product and on your eligibility. Certain products built on Claude may extend the option to use zero data retention (ZDR) with Claude Fable 5.2, Fable 5.1, and Fable 5 to their own eligible business customers. They do so under terms agreed with Anthropic.

Only certain products can offer this, so don't assume your vendor's does. Anthropic is working to broaden product support over time. The default for these three models is retention of prompts and completions for at least 30 days. The ZDR arrangement changes only how stored data is retained and reviewed, and Anthropic may modify or withdraw it, including in response to misuse.